**Q: A colleague told me that Claude's Messages API browser toolset goes beyond ordinary clicks and even has a triple-click for selecting a paragraph. Is that true?**

Your colleague is right. The `triple_click` action performs a triple left-click, which typically selects a line or paragraph. It is one of five click actions in the browser toolset:

- `left_click` clicks the left button.
- `right_click` clicks the right button.
- `middle_click` clicks the middle button.
- `double_click` performs a double left-click.
- `triple_click` performs a triple left-click.

All five act either at a viewport coordinate or on an element by reference. A reference is an identifier such as `"ref_7"` returned by an earlier `read_page` or `find` call. Each action has its own tool use block type, for example `BrowserTripleClickToolUseBlock`, with `toolset_name: "browser"`.